A nursing student cramming anatomy terms taps the quiz panel on her home screen all afternoon, and it suddenly says "Daily limit reached." The panel is a custom widget in Claude for Android (in beta on Pro, Max, and Ultra) that asks Claude for each new question. Every widget can ask Claude 30 times a day on each device, and after that it shows this message.

That daily cap sits alongside her plan's usage limits. Making a widget counts toward those limits, changing one counts, and so does each answer a widget gets from Claude. Her afternoon of quiz questions, plus any redesigns she asks Claude for, all draw on her plan's usage.